**Worked example: matching requests to ADITUS Evo tools**

The ADITUS Evo MCP connector gives an AI assistant natural-language access to event operations, attendee analytics, ticketing, access control and real-time business intelligence on the ADITUS Evo platform. Its marketplace listing names the tools, or individual operations, that it offers. The requests below are illustrations, each paired with the listed tool whose name fits it.

An organizer starts by looking around. A request to see the article groups corresponds to `get_article_groups`. Narrowing to one group by its identifier points to `get_article_groups_by_id`, and asking for that group's article layout points to `get_article_groups_by_id_article_layout`.

Next the organizer turns to access control. Two read tools apply to an access classification chosen by ID: `get_access_classifications_by_id_timeslots` for its timeslots and `get_access_classifications_by_id_article_assignments` for its article assignments.

Suppose that one timeslot is no longer wanted. The single-record tool for it is `delete_access_timeslots_by_id`, and removing the classification itself would use `delete_access_classifications_by_id`. An article group that is out of date matches `delete_article_groups_by_id`, while a single article matches `delete_articles_by_id`.

The remaining cleanup follows the same naming pattern. One booth is removed with `delete_booths_by_id`, one exhibitor with `delete_exhibitors_by_id`, one selection with `delete_selections_by_id` and one event with `delete_events_by_id`. In each case the `delete_` prefix marks a removal, the middle of the name gives the record type, and `_by_id` means that one record is addressed by its identifier.